**The judge's XML reply in the end-to-end evaluation**

The end-to-end evaluation in the Claude Cookbook guide "Retrieval augmented generation" (July 2, 2024) uses a Claude model as a judge, which was Claude 3.5 Sonnet in the recorded run. The judge compares each Generated Answer, produced by the retrieval pipeline, with a reference Correct Answer. Its reply is XML, with the reasoning placed ahead of the verdict:

```xml
<content>
<explanation>...</explanation>
<is_correct>true</is_correct>
</content>
```